**Q: Cowork in the Claude Desktop app says an MCP server rejected my credential and tells me to "run /mcp to reconnect". I can't find that command anywhere!**

`/mcp` isn't available in a Cowork session on your machine. Before Claude Code v2.1.302, Cowork showed the `run /mcp to reconnect` endings anyway. Later versions read:

```text
MCP server "<name>" rejected the credential from its headersHelper (check the helper, then start a new task or chat)
MCP server "<name>" rejected the Authorization header in its config (update it, then start a new task or chat)
```

With either wording the fix is the same. For a `headersHelper` script, check that it returns a credential the server accepts. For a header, update the `Authorization` value under `headers` in that server's configuration. Then start a new task or chat in Cowork.